# Troubleshooting a New Claude Code Plugin

These entries assume a local plugin named `my-first-plugin` with one skill, `hello`, defined in `skills/hello/SKILL.md`. A plugin is a directory of components plus a manifest, `plugin.json`.

**The plugin worked earlier and is absent now.**
Check how the session was started. Loading with `--plugin-dir` installs nothing and lasts for one session, so the plugin appears only when the flag is given. Start again with the path, which may point to wherever you keep the directory:

```bash
claude --plugin-dir ./my-first-plugin
```

**You are unsure which command runs the skill.**
Skills and agents from a plugin carry the plugin's name as a prefix, which keeps same-named skills from two plugins apart. The command is `/my-first-plugin:hello`.

**The skill runs when you type its command, but Claude never uses it unprompted.**
Open `SKILL.md` and look in the frontmatter for this line:

```markdown
disable-model-invocation: true
```

While it is present, Claude does not run the skill on its own. Delete the line if Claude should be able to do so.

**A component does not load.**
See whether it was saved inside `.claude-plugin/`. That folder is reserved for `plugin.json`. Skills and other components belong directly under the plugin's directory, next to `.claude-plugin/`.

**You suspect a mistake in the manifest or the frontmatter.**
Both can be checked without running the plugin:

```bash
claude plugin validate ./my-first-plugin
```

The output names the manifest path it examined. `✔ Validation passed` means the check succeeded. `✘ Validation failed` comes with a list of errors, which you fix before running the command again.